`AsyncTools` and `Budget` are two properties that a C# call to `client.Beta.Sessions.Create` can set beside the agent and environment IDs. The first, given a `BetaManagedAgentsSessionAsyncToolsEnabledParams`, enables async tools for the Claude Managed Agents (beta) session. The second sets the session's budget in cents, so `"2500"` is $25.00. A budget can't be added after the session is created.

```csharp
var session = await client.Beta.Sessions.Create(new()
{
    Agent = agent.ID,
    EnvironmentID = environment.ID,
    AsyncTools = new BetaManagedAgentsSessionAsyncToolsEnabledParams(),
    Budget = new() { MaxListCost = new() { Amount = "2500", Currency = "USD" } },
});
```